**Checklist: before you call `sessions().create` in Claude Managed Agents (Java SDK)**

A session is one run of an agent in an environment. Go through these items before starting one with the beta client.

1. **The agent and the environment already exist.** `SessionCreateParams` refers to both by ID. The agent goes into `.agent(...)`, and the environment's ID goes into `.environmentId(...)`.
2. **Imports come from the session package.** `SessionCreateParams`, `BetaManagedAgentsAgentParams` and `BetaManagedAgentsSessionAsyncToolsEnabledParams` belong to `com.anthropic.models.beta.sessions`. Classes used to define the agent, such as `AgentCreateParams`, `BetaManagedAgentsModel`, `BetaManagedAgentsAutoPolicy` and the toolset and tool config params, belong to `com.anthropic.models.beta.agents`.
3. **Async tools are requested if you want them.** They are enabled on the session builder by passing `BetaManagedAgentsSessionAsyncToolsEnabledParams.builder().build()` to `.asyncTools(...)`.
4. **You know the workspace of your API key.** The link to the session's trace depends on it.

With those settled, the call is:

```java
import com.anthropic.models.beta.sessions.BetaManagedAgentsSessionAsyncToolsEnabledParams;
import com.anthropic.models.beta.sessions.SessionCreateParams;

var session = client.beta().sessions().create(SessionCreateParams.builder()
    .agent(agent.id())
    .environmentId(environment.id())
    .asyncTools(BetaManagedAgentsSessionAsyncToolsEnabledParams.builder().build())
    .title("Quickstart session")
    .build());
```

To view the trace afterwards, append `session.id()` to `https://platform.claude.com/workspaces/default/agents/sessions/`. The `default` segment is correct for an API key in the Default workspace. For a key in any other workspace, put that workspace's ID in its place.